**Mid-conversation system messages need the native Claude API**

Mid-conversation system messages add system instructions partway through a conversation, and they are a feature of the native Claude API. The OpenAI SDK compatibility layer does not offer them. It collects every system and developer message, wherever it appears, and concatenates them with a single newline (`\n`) between them into Claude's top-level `system` field, ahead of all other messages. Prompt caching is in the same position: the compatibility layer doesn't support it, so it too requires the native Claude API.